**Worked example: an event registration form with Form Design & Copy**

Suppose an organizer needs an event registration form for a website and turns to Form Design & Copy, a plugin from Automations.app in the Claude plugin marketplace. The steps below apply the capabilities that the plugin's listing describes, in an order chosen for this example.

1. **Supply the inputs.** The organizer provides the website URL. A brand kit is an optional input, so the organizer may include one or leave it out.
2. **Draft the form.** Event registration is among the form types that the plugin drafts. The same inputs also serve for lead capture, email signup, contact, quote request, demo, and booking forms.
3. **Consider splitting it.** If the form seems long for one screen, the plugin can design a multi-step flow, in which the questions are spread over several stages.
4. **Preview it.** The plugin creates a responsive HTML preview of the form, meaning an HTML version whose layout adapts to the screen size.
5. **Address phone users.** Improving mobile accessibility is another capability that the listing names.
6. **Plan a test.** The plugin plans A/B tests, which compare two versions of a form. The listing gives their aim as more qualified leads.
7. **Consult the Poptin guidance if it applies.** The plugin includes guidance on Poptin embedded forms. That guidance is optional, so an organizer who does not use Poptin can skip this step.